**What has to change to leave global routing on Bedrock?**

*We run `global.anthropic.claude-opus-4-6-v1` today and want to try the US regional endpoint. Checklist?*

Edit the model ID, then verify two things. On Amazon Bedrock's `bedrock-runtime` endpoint, regional (CRIS) routing is selected by replacing `global.` with a regional prefix:

```text
global.anthropic.claude-opus-4-6-v1   (global)
us.anthropic.claude-opus-4-6-v1       (US regional)
```

First, the prefix must be one that your model takes. Second, the request must go to an AWS region that the prefix covers, such as `us-west-2` for `us.`.

Budget for the move too. Global endpoints route dynamically to regions with available capacity and have no pricing premium. Regional endpoints cost 10 percent more than global ones on Claude 4.5 and later models outside AWS GovCloud.